Whether an invention amounts to an abstract idea, a law of nature or a natural phenomenon is the US subject-matter eligibility question under § 101. When triaging invention disclosures, Anthropic's ip-legal plugin (in the claude-for-legal repository) puts that question in Screen 3 of its `/ip-legal:invention-intake` skill. By the skill's own account, no other screen is as difficult, as heavily litigated or as likely to need review by a specialist.